Answering a revenue or billing question can mean navigating dashboards and exports. For people whose billing and revenue data is in Sequence, a connector for Claude offers another route: Claude works with that data, and the user gets answers in plain language. This is the Sequence connector, which appears in the Claude marketplace under the tagline "Billing, invoicing, and revenue data tools for Sequence."